**Incident Reporting (Cyber Verification Program)**

Incident Reporting is the requirement in Anthropic's Cyber Verification Program (CVP) that sets deadlines for telling Anthropic about problems involving the access grant. Suspected breaches or misuse must be reported within 72 hours. For a security incident the deadline shortens to 24 hours. One of the available reporting channels is the customer's Account team contact. The requirement holds at every access level and also applies to grants held by an individual.